**Where the project's instruction files have to live**

Tomás, a game developer, wrote guidance for his TypeScript agent and saved it as `docs/agent-notes.md`. The agent ignores his naming scheme, and he wonders which paths get picked up automatically.

The Claude Agent SDK looks in set places when `settingSources` includes `"project"`. Here `<cwd>` means the working directory given by the `cwd` option, or the process's current directory if that option is unset.

- The root project instruction file loads from `<cwd>/CLAUDE.md` or `<cwd>/.claude/CLAUDE.md`.
- Project rules load from `<cwd>/.claude/rules/*.md` and from `.claude/rules/*.md` in parent directories.

Tomás puts the general guidance in `.claude/CLAUDE.md`, moves his asset-naming rules into `.claude/rules/assets.md`, and includes the project source in his `query()` options:

```typescript
options: {
  settingSources: ["project"],
  allowedTools: ["Read", "Edit", "Bash"]
}
```

In Python the same option is named `setting_sources`.